One set of case notes can yield three different status summaries in a law school clinic: a plain-language update for the client, an internal briefing for the professor, and a formal document with a caption formatted per local court rules. The underlying facts do not change between them; only the framing and the depth do. Producing whichever of the three is requested is the job of the `status` skill in the legal-clinic plugin, found in Anthropic's anthropics/claude-for-legal repository on GitHub.